# How to show a "tidying up" status while a chat compacts

A chat interface that streams replies from the Claude Messages API needs something to display while threshold compaction runs. This beta feature (`compact-2026-01-12`) summarizes older context mid-request once input tokens reach a trigger, and delivers the summary in a `compaction` block.

**1. Plan for an on/off indicator.** The block produces three events: `content_block_start`, one `content_block_delta` with the complete summary, and `content_block_stop`. Nothing partial arrives in between, unlike text blocks, so there is no progress to measure. Don't display the summary itself, since it can include confidential values.

**2. Turn the status on at the start event and off at the delta.** In Python with `claude-opus-5-6`:

```python
with client.beta.messages.stream(
    betas=["compact-2026-01-12"],
    model="claude-opus-5-6",
    max_tokens=16000,
    messages=messages,
    context_management={"edits": [{"type": "compact_20260112"}]},
) as stream:
    for event in stream:
        if event.type == "content_block_start" and event.content_block.type == "compaction":
            print("Tidying up the conversation...")
        elif event.type == "content_block_delta":
            if event.delta.type == "compaction_delta":
                print("Done.")
            elif event.delta.type == "text_delta":
                print(event.delta.text, end="", flush=True)

    message = stream.get_final_message()
    messages.append({"role": "assistant", "content": message.content})
```

**3. Record the turn from the final message.** `stream.get_final_message()` returns the accumulated message. Appending `message.content` as the assistant turn ensures that any `compaction` block is included in later requests.

**4. Leave earlier messages in place, or trim with care.** The API skips every content block before a `compaction` block it receives, so the list can stay as it is. Removing the compacted messages and sending the block onward is also allowed. Avoid that when the block's `content` is `null`, and note that with async tools a call can still be running at the block, so only the untrimmed list is always safe.